# Design note: a startup progress panel for Claude Code runs

**Goal.** Our dashboard launches `claude -p`, the non-interactive form of Claude Code, with `--output-format stream-json`. We want to show activity before the first turn begins.

**Precondition.** The launcher sets `CLAUDE_CODE_SYNC_PLUGIN_INSTALL`. With that variable set, Claude Code emits `system/plugin_install` events as marketplace plugins install before the first turn. We identify them by `type` `"system"` and `subtype` `"plugin_install"`, and use `session_id` to route each to the right panel. Every event also has a unique `uuid`.

**Mapping `status` to the UI.**

| `status` | Scope | Extra fields | Panel action |
| - | - | - | - |
| `started` | overall install | none | show the spinner |
| `installed` | one marketplace | `name` | add a success row |
| `failed` | one marketplace | `name`, `error` | add a failure row with the message |
| `completed` | overall install | none | hide the spinner |

`name` is the marketplace name, so rows are labeled by marketplace. Both `name` and `error` are optional fields, and the parser treats them that way.

**Other early events.** Installs are one of two things that can arrive ahead of `system/init`, the event that holds session metadata. The other is hook output: a configured `SessionStart` or `Setup` hook yields `hook_started`, `hook_progress` and `hook_response` events, streamed as the hook produces them. The panel displays these live.

**Final state.** When `system/init` arrives, the panel lists `plugins`, the ones that loaded successfully, by `name` and `path`. If `plugin_errors` is present, it shows each entry's `plugin`, `type` and `message`. Those errors include unsatisfied dependency versions and `--plugin-dir` problems such as a missing path or invalid archive. An absent key means there were no load errors.